Standard retention policy, and not zero data retention (ZDR), governs the data of one stable Claude Platform feature that bundles instructions with optional scripts and templates. A developer sorting features by whether they qualify for ZDR should place this one in the ineligible group, even though it has reached stable status. The feature is Agent Skills, whose modules are called Skills.